A gateway developer planned to write proxy code that adds an AWS header to each request, because her team wants its desktop traffic on a Bedrock tier other than on-demand.

Claude Desktop on 3P can send that header itself. The managed-configuration key `inferenceBedrockServiceTier`, labeled **Bedrock service tier** in the app, is an enum with two accepted values, `flex` and `priority`. The app sends the chosen value as the `X-Amzn-Bedrock-Service-Tier` header, so setting the key to `priority` replaces the proxy code she had in mind.

On-demand has no value of its own: to get it, leave the key unset. The key is available since version 1.5186.0 and can be set in an MDM profile, the local configuration file or the Admin Console, or returned from a bootstrap server.